`cache_read_input_tokens` and `cache_creation_input_tokens`, the Claude API usage fields for tokens read from and written to the prompt cache, are spelled differently in four SDK languages:

```text
API:        cache_creation_input_tokens   cache_read_input_tokens
Java, PHP:  cacheCreationInputTokens      cacheReadInputTokens
C#, Go:     CacheCreationInputTokens      CacheReadInputTokens
```

Java and PHP begin the names with a lowercase letter, and C# and Go begin them with a capital. When both values are 0, the prompt wasn't cached.